**Q: I saved raw video from the Zoom Meeting SDK on Windows to a .yuv file, and it looks corrupted when I play it back. What went wrong?**

The cause is mixed resolutions in the file or incorrect parameters, according to the Meeting SDK Windows reference in the Zoom plugin (Anthropic's knowledge-work-plugins repository). Start by checking the console output for resolution changes. Whenever the resolution changes, create a new file so that different frame sizes don't end up together. Then verify that your ffmpeg command matches the actual resolution of the recording. This example converts a 1280x720 file, so change the `-video_size` value if yours differs:

```cmd
ffmpeg -video_size 1280x720 -pixel_format yuv420p -f rawvideo -i output.yuv output.mp4
```